An engineering manager asks a developer for a chart of latency against load for the team's MCP server. The developer has run a test across four rising levels, but the figures she reads at the top of the result blend all the levels together.

That is how the MCP Inspector lays out the summary of a stepped load run, meaning one started with `--load-steps` or `--load-ramp`. The totals stay at the top level and cover every stage. The per-level numbers are in an added `stages` array, which holds one full summary for each stage that ran. Every entry carries `stage`, `stepBy` and `level`, so she can plot each entry's latency against its `level`. Adding `--format json` in the CLI lets her save the summary to a file:

```bash
mcp-inspector --cli <server> --method tools/call --tool-name search \
  --tool-arg query=mcp --load --load-steps 10,25,50,100 --format json > stages.json
```